**I assumed an unanswered dialog in Claude Code always just gets dismissed and the work carries on. Is that true for the Fable usage-credits prompt too?**

No, that prompt is the exception. The `dialogExpiry` setting puts a deadline on dialogs Claude Code forwards to a remote client and on the approval dialog for a held cross-session message. If one of those goes unanswered, Claude Code cancels it and continues with its no-action default, which matches what you expected.

From Claude Code v2.1.236 onward, the deadline also reaches the mid-session Fable usage-credits consent prompt, though only in some sessions. When time runs out on that prompt, Claude Code ends the turn instead of continuing. The deadline defaults to `"5m"`, and `"never"` disables it.